**Having rolled out AI at other enterprises, I expect a bank deployment to be slower and more involved. Fair assumption?**

Yes, by Anthropic's account. "Building AI agents for financial services" says banks and financial institutions face challenges that make AI agent implementation more complex than typical enterprise deployments. It points to three factors in combination: complex financial contexts, regulatory requirements and direct impact on customer outcomes. Every decision can affect customer finances, regulatory compliance and institutional risk, so the stakes are higher. Anthropic sums up the resulting implementation environment as one where "thoroughness trumps speed."